**I wrote one shared length check for all the text fields on a Claude Tag credential, and a teammate says that's a bug. Is it?**

Your teammate is right, because the fields use two units. The Claude Tag API (beta, Claude Enterprise only) measures a Bundle credential's `display_name` in characters, with a maximum of 255. The other text limits are in bytes: for example, 1–512 for `username`, 8,192 for `password`, 65,536 for `key` and 128 for each `path_prefixes` entry.

The difference shows up with characters that take more than one byte. A character count can pass a `username` that exceeds 512 bytes, and a byte count can wrongly reject a valid name. Use two checks. A `display_name` over 255 characters gets `400` with no error code, as does a field over its byte limit.